**I tried `page=2` on the environments list, assuming it works like numbered pages. What am I supposed to put there?**

The `page` query parameter on the Claude API's beta List Environments endpoint (`GET /v1/environments`) takes an opaque cursor string, so a page number is the wrong input. Copy the `next_page` value from the previous response and send it unchanged:

```bash
curl "https://api.anthropic.com/v1/environments?page=page_MjAyNS0wNS0xNFQwMDowMDowMFo=" \
    -H 'anthropic-version: 2026-10-21' \
    -H 'anthropic-beta: managed-agents-2026-04-01' \
    -H "Authorization: Bearer $ANTHROPIC_API_KEY"
```

Leave `page` off the first request, since no cursor exists yet. Repeat with each new token, and stop once `next_page` is `null`, which signals that no further results are available.